A developer maintains a city events guide. To give Claude fresh information, he scrapes a handful of sites himself and pastes the text into the prompt. He would like Claude to do the lookups, with a cap on how many it makes.

The web search tool does this in the Messages API (`/v1/messages`). It is enabled by adding a `web_search` tool to the request's `tools`, and the response includes citations for sources drawn from the results.

Settings belong on that tool entry itself. These include `max_uses` for capping searches, domain lists for controlling which sites are used, and `user_location`. For the events guide, he adds the tool, for example the basic version `web_search_20250305`, and places `max_uses` on it. If Claude goes over the cap, the API still returns a 200 response, and the search result block carries the error code `max_uses_exceeded`.